A startup's engineering lead inherits a fork of Anthropic's browser automation example and asks which model its element lookup calls, and whether that model is still available. In the browser-use-demo of the anthropics/claude-quickstarts GitHub repository, the `find` action in `browser_use_demo/tools/browser.py` was moved to `claude-sonnet-5-5` on 9/29/26.

Before that date it used `claude-3-5-sonnet-20241022`, a retired model that returns 404. The failure was easy to miss because the 404 error was swallowed. The changelog says this happened the same way as with a `TypeError` fixed on that date, which came from passing a `temperature` argument that the `anthropic` SDK 1.0 and later no longer accepts and which made `find` always fall back to plain text search. If the fork still names `claude-3-5-sonnet-20241022` in `find`, it lacks this fix.